Two quantities determine what a managed agent session with Claude costs: how many tokens it consumes and how much session runtime it accrues. A forecast that tracks only one of them is incomplete, because Claude Managed Agents bills on both. Teams planning a self-hosted setup should ask their Anthropic account team, which is the contact for the pricing of self-hosted Claude Managed Agents.